**Design note: the trust boundary of computer use in the Claude Code CLI**

Claude Code's sandboxed Bash tool isolates filesystem and network access. Computer use, the feature that lets Claude click, type and view the screen, has no such separation from your desktop: it runs on the real one, with access to whichever apps you approve. Claude checks each action and flags potential prompt injection from on-screen content, but the trust boundary still differs from the sandbox's.

Five guardrails reduce the risk, and none of them needs configuring.

1. **Per-app approval.** Claude can control only the apps approved in the current session.
2. **Sentinel warnings.** Before you approve an app that grants shell, filesystem or system settings access, the prompt flags it. Terminal, Finder and System Settings are examples.
3. **Terminal excluded from screenshots.** Because Claude never sees the terminal window, on-screen prompts from the session have no path back into the model.
4. **Escape.** `Esc` in the terminal stops Claude.
5. **Lock file.** A single session controls the machine at any time. It acquires the lock on its first computer use action and gives it up on exit, not at the end of the task. A second session's attempt fails with an error that names the holder, which has to be exited first.

You can also keep a list of denied apps. It is set in the Desktop app, under **Denied apps** in Settings, and the CLI uses that same list from Claude Code v2.1.339 onward.

All of this concerns the CLI on macOS 14 or later in an interactive session, on Pro, Max or Ultra, or in the Team and Enterprise public beta (v2.1.336 or later, turned on by an Owner).